**The `/effort` command in Claude Code**

`/effort` is the Claude Code command for choosing the effort level. It offers six options:

- **low**: uses fewer tokens and is faster
- **medium**
- **high**: uses more tokens and brings more intelligence
- **xhigh**
- **max**
- **auto**: Claude chooses the level for each request

To make the selection, run the command in a Claude Code session:

```
/effort
```